Curative is building a national provider network with agents on Claude. One of those agents is a deal-making agent, which negotiates 2,000+ provider contracts a week. Anthropic tells the story in "How Curative is building a national provider network with agents on Claude," listed among both its startup resources and its healthcare and life sciences resources.